**Replaying history without re-running finished Managed Agents tools**

History holds a tool call first and its result later, so a client that acted on each replayed event would start work that already ended. The Python reference loop for Claude Managed Agents (beta; Python 3.11+, `anthropic` 2.19.0+) reads the entire history into its state and only then updates its prompt and tool tasks, a single time. Events emitted during that read aren't lost, because the live feed is already open. In code, the loop enters `async with await sessions.events.stream(session.id) as stream:` and afterwards iterates `sessions.events.list(session.id)`.